**I thought effort support in the Claude Models API was one yes/no flag. Now I want a dropdown with only the effort levels that a model accepts. Possible?**

It is, because the Models API reports more than a single flag. Under a model's `capabilities.effort`, each effort level has its own entry: `low`, `medium`, `high` and `max`. Read `.supported` on each one and build the dropdown from the results. In the Python SDK, guard `capabilities` first, since it can be `None`:

```python
m = client.models.retrieve("claude-opus-4-8")
if caps := m.capabilities:
    levels = {
        "low": caps.effort.low.supported,
        "medium": caps.effort.medium.supported,
        "high": caps.effort.high.supported,
        "max": caps.effort.max.supported,
    }
```